**Decision Guide: Does the Datarails FinanceOS Connector Fit the Task?**

Datarails FinanceOS offers a connector that lets Claude answer plain-language questions about a company's consolidated financial data. The questions below compare a task with what the connector's Claude marketplace listing claims.

**Is the user in a finance role?** The listing says the connector is built for controllers, CFOs and FP&A (financial planning and analysis) teams who want their numbers at their fingertips.

**Is the question about the company's own figures?** The connector covers budgets, forecasts, actuals and business metrics. The listing says that answers are grounded in the company's live finance tables.

**Does the task involve examining metrics or tables?** Three kinds of work are named. Users can discover the business metrics that their organization has defined and check the health of those metrics. They can aggregate and filter raw finance tables. They can also profile data quality.

**Is it a lookup?** The connector supports looking up FX (foreign exchange) rates and DR.GET Excel functions. It also supports browsing the org structure, the filebox and the company profile.

**Does the task require changing financial data in Datarails?** If so, the connector does not fit. It is read-only and never creates, modifies or deletes financial data in Datarails.

As an example, an FP&A analyst who wants to filter a raw finance table and then check an exchange rate has two tasks that the listing names. An analyst who wants to correct a number in that table has a task that the read-only connector does not perform.